**The Download file dialog in Claude**

**Download file** is the confirmation dialog that Claude shows when an MCP App, an MCP server's interactive UI rendered in Claude, calls `app.downloadFile`. It lists the files contained in the request, and the download starts only when the user clicks **Download**. For a request with several files, the title is **Download files**. A request for `file:///shopping-list.csv`, for instance, brings up a dialog that lists `shopping-list.csv`. One exception applies: if any file name ends in an extension on Claude's blocked list, Claude refuses the whole request and no dialog appears.